The `edits` array inside `context_management` lists the context editing strategies that the Claude API applies to a request. Context editing is a beta feature, enabled with the `context-management-2025-06-27` header, that clears older content from conversation history on the server. One array can hold both thinking block clearing (`clear_thinking_20251015`) and tool result clearing (`clear_tool_uses_20250919`). Order matters when both appear: the thinking strategy must come first. In Python, the parameter looks like this:

```python
context_management={
    "edits": [
        {"type": "clear_thinking_20251015"},
        {"type": "clear_tool_uses_20250919"},
    ]
}
```